The owner of three laundromats already has a TypeScript function that reports which dryers are free. His developer wants an agent to use it and wonders where that function is supposed to run.

With Claude Managed Agents it stays in the developer's own program, as a custom tool. When the agent wants it, the session emits an `agent.custom_tool_use` event carrying the tool's `name` and `input`. For a permitted call, the client executes its own function and returns the output in a `user.custom_tool_result` event. Below, `callTool` is a dispatcher the developer writes, and the snippet is the path for `evaluated_permission` of `"allow"`:

```typescript
await client.beta.sessions.events.send(session.id, {
  events: [
    {
      type: "user.custom_tool_result",
      custom_tool_use_id: event.id,
      content: [{ type: "text", text: await callTool(event.name, event.input) }],
    },
  ],
});
```

An `"ask"` call needs approval before the function runs, and a denied call isn't run at all.